The first colon in a Compose `volumes:` line divides the host path from the container path. When you upgrade self-hosted Claude Managed Agents from 0.15.0 or earlier on Docker Compose, the `cma-onprem` rename applies only to the container path, which is on the right. With an example host directory, the edit looks like this:

```yaml
# before
- /srv/cma-onprem/files:/etc/cma-onprem/files
# after
- /srv/cma-onprem/files:/etc/cma-server/files
```

Renaming the host path as well makes Docker mount an empty directory.